**Before changing any code, I'd like a dry run on Claude Fable 5.2 that only tells me which thinking blocks my edits break. How do I get that without failing requests?**

A pure report-only run isn't offered on Claude Fable 5.2 or Claude Mythos 5.2. The record-only mode, in which you leave `prefix_mismatch_behavior` unset and the response lists a `thinking_mismatch_allowed` entry, is unavailable on both. With the field unset, a failed prefix check (the test that the conversation before a replayed thinking block hasn't changed) returns a 400 on every account.

Your one non-failing option is `prefix_mismatch_behavior` set to `"drop_block"`. The request then goes through, and the blocks that failed are dropped with the reason `prefix_binding_mismatch`, so the model answers without that reasoning.